**I'm new to tunnels in the Claude API. Why does a tunnel want a CA certificate from me? What does Anthropic actually do with it?**

Anthropic uses it to check your gateway. When Anthropic terminates the inner TLS session, it verifies the gateway's server certificate against the CA (certificate authority) certificate that you registered on the tunnel. What you upload is the public CA certificate, with no private-key material. You register it with `POST /v1/tunnels/{tunnel_id}/certificates`, an endpoint of the Tunnels API. That API is in research preview, needs the `anthropic-beta: mcp-tunnels-2026-06-22` header, and may change without a deprecation period.